**I created the executor, so I own its lifecycle, right? I plan to hand my application-wide pool to `completionExecutor` on the Anthropic Java client.**

Not in this case. When the executor that you pass to `completionExecutor` is an `ExecutorService`, the Anthropic Java SDK shuts it down as part of closing the client. An application-wide pool would be shut down for every other part of your program too, and the same applies to a pool shared with another client. Create an executor used only by this client:

```java
AnthropicClientAsync client = AnthropicOkHttpClientAsync.builder()
    .fromEnv()
    .completionExecutor(Executors.newVirtualThreadPerTaskExecutor())
    .build();
```

That example needs Java 21 or later; on earlier versions, pass `Executors.newCachedThreadPool()`. The `completionExecutor` method is available in the latest version of the SDK.